**Q: We're building on Zoom's Video SDK rather than the Meeting SDK, and I've been hunting for the call that splits people into breakout rooms. Where is it?**

According to the breakout-rooms reference in the Zoom plugin for Claude (anthropics/knowledge-work-plugins), the Zoom Video SDK does not have native breakout rooms. It uses a concept called "Subsessions" instead, which requires manual session management. Three jobs fall to you as the developer:

1. Create separate Video SDK sessions.
2. Move participants between those sessions programmatically.
3. Implement your own room management logic.

For more on this approach, the reference links to Zoom's developer blog post at https://developers.zoom.us/blog/build-breakout-rooms-for-video-sdk/.